# Review checklist: faults in a Word-path lesson and their fixes

On its Word path, Anthropic's `k12-lesson-plan-creation` skill renders a lesson's Word documents from the blocks in `lesson.json`. A reviewer can look for the following faults.

**A table typed with markdown pipes.** The print-safety rules forbid it. Replace it with a `table` or `data_table` block.

**A number line typed as a string of digits.** Use the `number_line` block, which draws the line from `min`, `max`, `ticks` and optional `marks`. This one has only its end labels and no tick marks, so students partition it themselves:

```json
{"type": "number_line", "min": 0, "max": 1, "ticks": 0}
```

Dropping `ticks` altogether gives a different result: the default of 10 evenly spaced segments.

**Displayed material on a student page.** Anything the teacher displays belongs in the lesson plan's Materials and phase script. The student page carries only what is printed on it.

**A phase crowded with callouts.** One or two is the ceiling, since a `callout` marks the few moments a teacher must not miss and the rest of the phase is plain script. Watch-fors and confer prompts move to `labeled` or `instructions` blocks.

**The standard quoted twice.** It is quoted verbatim a single time, in the target-standard callout built from `shared`, the file's content registry.

All of these corrections follow the same route. The skill instructs Claude to change `lesson.json` and re-render, never to edit the generated document or write layout code. If the renderer's behavior is in question, `rendering/docx.md` specifies it fully, and Claude is told not to open, cat, head or grep the scripts in `scripts/`.